**Batch your reviews**

Batching reviews is a Claude Tag habit for handling many Slack threads: go through several of Claude's threads in one sitting. This costs less than reviewing the same number scattered over the day, because each return is a context reload. The habit matters since Claude runs as many threads as you start, while those needing your judgment reach you serially.